On a ski resort's lift pass help page, the transcript opens with a wall of internal instructions and the word "Understood", and raw data structures appear after every price lookup. The Python developer has been looping over the whole message list and printing each entry.

That list serves the Claude API as well as the screen. In Anthropic's Streamlit example for a customer support agent, the first two entries are seed messages: the task instructions and the assistant's acknowledgment. Tool use exchanges, in which Claude asks the application to run a function and receives its result, are stored as lists of content blocks. The display loop filters out both kinds:

```python
for message in st.session_state.messages[2:]:
    # ignore tool use blocks
    if isinstance(message["content"], str):
        with st.chat_message(message["role"]):
            st.markdown(message["content"])
```

The `[2:]` slice skips the seed pair, and the `isinstance` test renders only messages whose content is a string.